Every Sunday night, a library catalog vendor's script inspects the signed record of Anthropic access events, writes "passed" to a status table and discards everything else it downloaded.

Both habits need changing for the Access Transparency transparency log, a beta feature read through the Compliance API. Weekly is too slow: verification should run at least daily, and hourly is a reasonable schedule.

A pass flag is also the wrong thing to keep. The job should durably save the last checkpoint it verified, which is the signed statement committing to every log entry so far. On the next run, a consistency proof from that saved checkpoint to the latest one, available from `GET /consistency` under `/v1/compliance/transparency_log/`, shows that the history already observed only grew. Lacking the saved checkpoint, the vendor learns that the log is consistent today and nothing about whether it has remained so since monitoring started.